**My MCP server runs a slow tool call as a task. Does Claude Code just sit there blocked in the terminal until it's done?**

Not since Claude Code 2.1.319 (November 6, 2026), which added support for MCP tasks in the terminal. When an MCP (Model Context Protocol) server runs a tool call as a task, Claude Code moves it to the background right away and tells Claude the result when the task finishes.

If you prefer the blocking behavior, the same release added the `CLAUDE_CODE_DISABLE_MCP_TASK_BACKGROUND` environment variable. It makes Claude Code wait for the MCP task inside its tool call instead of sending it to the background immediately.